**Nervous question: will deleting a user profile on the Claude API take our uploaded files or batch results down with it?**

No. `DELETE /v1/user_profiles/{id}` leaves your workspaces in place, and data stored in them, such as files and message batch results, stays too. What goes away is the profile itself plus the details you supplied for it, including `name`, `external_user_details`, and `metadata`. Anthropic's trust and safety records about that user profile ID are not removed.

There is one way to lose access along the path. A profile attached to a workspace can't be deleted until that workspace is archived, and after archiving you can no longer reach the workspace's files or batch results. Take out what you need first.